A Windows developer on an escape-room hint generator copies a sign-out command from a Linux colleague, and PowerShell does not recognise `env`. Her machine routes Claude API calls through a gateway set in `ANTHROPIC_BASE_URL`.

In the `ant` CLI, `ant auth logout` deletes the tokens of the active profile, and `--all` deletes every profile. From `ant` 2.9.0 logout also revokes tokens, at the profile's saved `base_url` or else at `ANTHROPIC_BASE_URL`, so a proxy or gateway named there could get them. That is why her colleague's command began with `env -u ANTHROPIC_BASE_URL`. PowerShell lacks `env`, so she uses this form:

```powershell
$env:ANTHROPIC_BASE_URL = $null; ant auth logout
```

She runs it in a new window, since it clears the variable for that window. Adding `--all` would remove all her profiles.